Before writing any application code, Roya Hakimi wants a quick terminal test that her new API key works and that she has the right name for the Claude model her bookkeeping tool will use. She would rather not install anything.

A single curl command against the Claude API's beta Get a Model endpoint does this. She exports the model identifier or alias as `MODEL_ID` and her key as `ANTHROPIC_API_KEY`, then runs:

```bash
curl https://api.anthropic.com/v1/models/$MODEL_ID \
    -H 'anthropic-version: 2026-10-21' \
    -H "Authorization: Bearer $ANTHROPIC_API_KEY"
```

The key travels as a bearer token in the `Authorization` header, and the version header is `anthropic-version: 2026-10-21`. A successful 200 response is a JSON description of the model, including its `id` and `display_name`, which confirms the name Roya typed.